**What Submit for review replaces during an open app review**

**Submit for review** in the **Connectors** area of an app's **Settings** tab might be available in the Claude Console even while that sign-in-with-Claude OAuth app (beta) is under review. Used from your default workspace, it adds connectors to the review in progress. It stands in for one thing only: selecting connectors at publish time. You still test each connector, show the Claude sign-in button to everyone when the app is **Active**, and check each connector's status.